**My Python code crashes reading `r2.diagnostics.cache_miss_reason.type` because something is `None`. How should I handle the cache diagnostics result?**

Check two levels before reading `.type`. Here `r2` is a Claude API response, from the Python SDK, to a request that passed the previous response's `id` as `previous_message_id`:

```python
diagnostics = r2.diagnostics
if diagnostics is None:
    print("No divergence detected.")
elif diagnostics.cache_miss_reason is None:
    print("Comparison still pending.")
else:
    print(f"cache_miss_reason: {diagnostics.cache_miss_reason.type}")
```

On such a turn, `diagnostics` being `None` means no divergence was detected. A `diagnostics` object whose `cache_miss_reason` is `None` means something different: the comparison was still running, so treat it as inconclusive and check the next turn. Only in the remaining case does `cache_miss_reason.type` hold the cache miss reason.